`stream.finalMessage()` (TypeScript), `stream.accumulated_message` (Ruby), and `stream.get_final_message()` (Python) do the same job in three Anthropic SDKs: each provides the complete `Message` built from the events of a Claude Messages API stream. All three languages open that stream with a call named `.stream()`. The Python and TypeScript SDKs offer multiple ways of streaming, and the Python SDK allows sync streams as well as async ones.